**No speaker button for a mod's theme sound: version and loading**

A session title bar without a speaker button in the Claude Desktop app is worth two early checks: whether the Claude Code mod loaded at all, and which version the Code tab runs. Theme sound needs v2.1.329 or later, and `/status` in the Code tab reports the number. For an earlier version, the remedy is updating the Desktop app, followed by a new local session. On those older builds the mod's `$.theme.set` call is refused with an error such as `theme.set does not know the attribute "sound"`.